`last_id` in a window-poll response from Anthropic's Compliance API Activity Feed supplies the value for fetching the next page. When `has_more` is `true`, the window might hold more than one page, so the client sends `last_id` as `after_id` and repeats until `has_more` is `false`. Here `$LAST_ID` holds the previous response's `last_id`:

```bash
curl --fail-with-body -sS -G \
  "https://api.anthropic.com/v1/compliance/activities" \
  -H "x-api-key: $ANTHROPIC_COMPLIANCE_ACCESS_KEY" \
  -H "anthropic-version: 2026-10-21" \
  --data-urlencode "created_at.gte=2026-04-20T07:00:00Z" \
  --data-urlencode "created_at.lt=2026-04-20T08:00:00Z" \
  --data-urlencode "limit=5000" \
  --data-urlencode "after_id=$LAST_ID"
```

Choosing a smaller time window is the alternative.